A tools developer, Leilani, has a Go admin page that already displays a case fetched from the Claude API. The administrators now want a button that sends their answer back. She looks for an `Update` method on cases and finds none.

For compliance review cases, the beta method to use in the Anthropic Go SDK (anthropic-sdk-go) is `client.Beta.Compliance.Review.Cases.Respond`. It sends POST /v1/compliance/review/cases/{case_id}/respond. The arguments are a context, the case ID as a string and an `anthropic.BetaComplianceReviewCaseRespondParams` value. It returns `(*anthropic.BetaComplianceReviewCase, error)`, the same case type that `Cases.Get` returns, so Leilani's display code can accept the result.

```go
// client is an existing SDK client
var params anthropic.BetaComplianceReviewCaseRespondParams // fill in first
reviewCase, err := client.Beta.Compliance.Review.Cases.Respond(ctx, caseID, params)
```